Cogent named two capabilities it was working toward next in its case study on claude.com: fully autonomous remediation, where systems identify and fix vulnerabilities with minimal intervention, and offensive security simulation, where agents replicate attacker behavior. CTO Geng Sng said, "We are exploring Claude-powered agents that simulate sophisticated attackers, chaining misconfigurations and privilege escalations to uncover attack paths before adversaries do." Sng described the goal as fully autonomous systems that reduce millions of exploitable issues toward zero.